`sandbox.bwrapPath` points the Claude Code sandbox at a bubblewrap (`bwrap`) binary installed outside `PATH`, such as a vendored copy on an air-gapped host. Claude Code uses the path for the startup dependency check and again when it wraps each sandboxed command. The key is managed-only and applies to Linux and WSL2 only. Its value must be an absolute path; Claude Code drops a relative path and falls back to finding `bwrap` on `PATH`, which is also the behavior when the key is unset.

```json
{
  "sandbox": {
    "enabled": true,
    "bwrapPath": "/opt/admin/bwrap"
  }
}
```